When a bookkeeping startup dropped an invoicing integration, a developer archived the stored logins that its agents had used and assumed the tokens were gone. The company is now planning its move to self-hosted Claude Managed Agents 0.20.0.

The assumption doesn't hold for vaults or credentials that were archived before 0.20.0. Their secrets can stay in the deployment's database or secret manager after archiving. Upgrading doesn't replace the cleanup, so the startup needs to find those archived vaults and credentials and delete them.

Most upgrade preparations are due ahead of the maintenance window, but this one is flexible: the deletion can happen either before or after the upgrade. A team short on time can schedule it as a follow-up task, provided that it does get done.